Fish and bash keep the completion script for the Claude API's CLI in different places. In fish the destination is `~/.config/fish/completions/ant.fish`, and in bash it is `/etc/bash_completion.d/ant`.

```bash
# fish
ant @completion fish > ~/.config/fish/completions/ant.fish

# bash
ant @completion bash > /etc/bash_completion.d/ant
```

Scripts exist for zsh and PowerShell too. The `ant` tool generates each of the four itself, through `ant @completion` followed by a shell name.